A slow tool, a retry after a rate limit or lengthy processing in the application's own code keeps a user waiting even when the Claude API responds quickly. Network transit, queues and a compaction do the same. All of these fall under "everything else" in the approximate formula task time = calls × time to first token + output tokens ÷ output speed + everything else. That term is time outside the model, and reducing it counts among the five ways of making a task shorter.